**Comparing chdb-datastore and chdb-sql**

The ClickHouse Best Practices plugin in Claude's marketplace is presented in its listing as 28 best practice rules, prioritized by impact, covering ClickHouse schema design, query optimization and data ingestion. Two of the skills it includes are named for chDB and deal with working on data directly. They differ in the interface the user wants and in the data locations their descriptions name.

| | chdb-datastore | chdb-sql |
|---|---|---|
| What the user wants | To filter, group, aggregate or join tabular data, or to speed up slow pandas | To run SQL, especially analytical SQL |
| Data named | pandas DataFrame, parquet, csv, Arrow, json | Local files (parquet, csv, json), URLs, S3 paths, remote databases |
| Interface | chDB DataStore, which has the same API as pandas | SQL |

Parquet, csv and json appear in both descriptions, so the file format alone does not settle which skill fits. A user with a parquet file who wants pandas-style grouping matches chdb-datastore, since chDB DataStore keeps the pandas API. A user who wants to write an analytical SQL query over that same file matches chdb-sql.

The lists diverge beyond those three formats. Arrow data and pandas DataFrames are named for chdb-datastore. The chdb-sql description reaches outside the local machine, to URLs, S3 paths and remote databases such as Postgres, MySQL, MongoDB, ClickHouse Cloud, Iceberg and Delta Lake.